**Who actually runs the servers behind Claude Platform on AWS? I assumed AWS did, given the name.**

Anthropic does. Claude Platform on AWS launched on May 11, 2026, with the Claude API running on Anthropic-managed infrastructure that developers reached through AWS. The AWS side of the arrangement was access and payment: native AWS endpoints, AWS billing, and IAM authentication.

At launch, those endpoints gave access to the full Messages API, Files API, and Message Batches API, along with Claude Managed Agents, Agent Skills, code execution, and tool use. For an architecture diagram, label the infrastructure as Anthropic-managed and the endpoints, billing, and authentication as AWS.